**Decision guide: routing a vendor MSA that states no price**

This guide covers one branch of the vendor-agreement-review skill in Anthropic's commercial-legal plugin (repository anthropics/claude-for-legal). It applies when the main agreement gives no dollar value. The skill calls that arrangement typical: a master services agreement (MSA) sets the terms, and the Order Form carries the price.

**First decision: stop.** Approval routing depends on dollar thresholds from the team's escalation matrix. Without a figure, Claude is told to halt and request the annual contract value (ACV) before doing escalation math or applying any threshold. The scripted message opens this way:

> The MSA itself doesn't state an annual contract value. The Order Form carries the price. Your escalation threshold is $[X from the matrix]. Before I route this, I need the ACV.

**Second decision: the user picks one of three paths.**

| What the user can supply | Option | Effect |
|---|---|---|
| The Order Form value | Paste it (the preferred path) | The figure is used for both routing and the memo |
| Only a rough position | Say whether the deal is above or below the threshold | Routing follows that answer, and the memo flags that it was assumed without an ACV in hand |
| Neither | Route to the higher approver regardless | The conservative path, which the skill calls "safer for a review you haven't priced" |

**The excluded path.** Claude is not to pick a value silently and let that value determine routing. The skill's reasoning is that such an assumption carries forward into the approval call, "which is a place the review shouldn't be guessing." The above-or-below option also routes without an ACV, but the user supplies that answer and the memo discloses it.